The workspace picker on the Claude Console Webhooks page (`platform.claude.com/settings/webhooks?workspace=default`) selects which workspace you are registering a Claude Managed Agents (beta) webhook endpoint in. An endpoint belongs to exactly one workspace. Three things define it: a URL that receives deliveries, the event types it subscribes to (a list of `data.type` values such as `session.status_idled`), and a signing secret for verifying deliveries. Events whose type is missing from that list are not sent to the endpoint.